`/legal-clinic:draft`, the first-draft skill for law school clinics in Anthropic's claude-for-legal repository, routes each draft according to the supervision style in the clinic's CLAUDE.md:

- **Formal queue:** the draft goes to the queue and the student sees "queued for [Professor]".
- **Configurable flags:** if the document type is a flag trigger, as court filings usually are, the output includes "CHECK WITH [PROFESSOR] BEFORE FILING".
- **Lighter-touch:** the draft gets the standard safeguard label and no additional gate, but court filings still go to the professor before filing.